**Runbook: remove self-hosted Claude Managed Agents from a Kubernetes cluster**

This runbook deletes the `cma` namespace (dispatcher and sandboxes) and the `cma-server` namespace (servers). Everything inside them goes, including Secrets, the sessions' `/workspace` volumes, and any database that runs there. A database outside those namespaces is untouched.

**Before you start**

1. Copy the session files that you need. All sessions lose their files, regardless of age.
2. If you plan to use an outside database again, copy its password, the encryption key, and any earlier keys in `CMA_STORE__CREDENTIALS_ENCRYPTION_KEYS_RETIRING`. They are in the `cma-server-db` and `cma-server-keys` Secrets, which have earlier names when the server values file sets `earlierNames: true`.
3. If Argo CD or a similar tool manages the deployment, turn off its automated sync permanently.

**Step 1: Stop the dispatcher and delete the sandboxes.** This comes before the charts because `helm uninstall` doesn't stop the sandboxes that the dispatcher made for sessions, and they lose their network access.

```bash
kubectl -n cma scale deployment/cma-dispatcher --replicas=0
kubectl -n cma delete sandboxwarmpools --all
kubectl -n cma delete sandboxclaims --all
```

On Google Kubernetes Engine (GKE), add:

```bash
kubectl -n cma delete sandboxes --all
```

**Step 2: Wait.** Rerun this command until the sandboxes, their pods, and their volumes have disappeared. Any `cma-egress` pods remain until step 3.

```bash
kubectl -n cma get sandboxes,pods,pvc
```

**Step 3: Uninstall the charts and delete the namespaces.**

```bash
helm uninstall cma --namespace cma
helm uninstall cma-server --namespace cma-server
kubectl delete namespace cma cma-server
```

**Afterward.** With a storage class whose reclaim policy is `Retain`, the disks behind the deleted volumes stay until you delete them yourself.